Omar is an on-call engineer whose monitoring only logs "request failed" when the job that reads Claude project labels breaks. He wants alerts that tell the failures apart.

Get Project Tags in the Claude Admin API (`GET /v1/organizations/apps/projects/{claude_project_id}/tags`, in beta for eligible Claude Enterprise organizations) has two specific error codes, and each appears in the response body at `error.details.error_code`. The code `cmek_key_disabled` comes with HTTP status 400, and `sandbox_egress_restricted` comes with HTTP status 403. Omar's handler should log that field along with the status and raise a separate alert for each code. It also needs a fallback branch, because the endpoint, like any method, can return the general HTTP errors as well.